**The reversible option applies to organization-owned plugins**

The reversible option is one of two ways in the Plugins API to take a plugin away from members, for example while a security review is under way. It is for organization-owned plugins, whose `owner` field reads `{"type": "organization"}`. The other option is permanent. The Plugins API serves Claude Enterprise organizations only, not Claude Console organizations or those with HIPAA readiness enabled.